Failed package installs in Claude Science while you're off your organization's VPN can trace back to the saved package mirror. When Claude runs code in the virtual machine on your computer and that mirror is unreachable, installing packages doesn't succeed. Check whether your computer can currently reach the mirror, for instance by reconnecting to the VPN.